**Managed settings that restrict Claude Code on a developer's computer**

Managed settings are where an administrator of a HIPAA-ready organization limits what Claude Code runs and reaches locally. Permission rules control which commands Claude runs. Required Bash sandboxing, paired with a locked list of allowed hosts, controls where sandboxed shell commands connect. The `allowManagedHooksOnly` key restricts hooks and mods added by developers and their plugins; check what still runs when it is set. Managed MCP configuration, such as a server allowlist, decides which MCP servers load. A marketplace allowlist or blocklist governs where developers install plugins from.